**Q: I'm new to Anthropic's small-business plugin. What do I need to have connected before I use the tax-prep skill, and what if I haven't connected my accounting software?**

The tax-prep skill requires a ledger, meaning your accounting system. It accepts MYOB, NetSuite, QuickBooks, Xero, or Zoho Books, and it uses whichever one is connected. If none is, the skill tells Claude to ask you for two files before starting: a P&L (profit and loss) export and a payee-level payment export. Gusto, PayPal and Stripe are handled more loosely. The skill uses them when they are connected and relies on CSV upload otherwise.